**Q: I believe `SELECT * EXCEPT` works in any SQL warehouse when I want everything but one column. True?**

That is mistaken. In the SQL dialect reference from the data-context-extractor skill in Anthropic's data plugin, only BigQuery and Databricks SQL use `EXCEPT` for dropping a column from `SELECT *`, and Snowflake uses a different keyword, `EXCLUDE`:

```sql
-- BigQuery
SELECT * EXCEPT(column_to_exclude)
-- Databricks SQL
SELECT * EXCEPT (column_to_exclude)
-- Snowflake
SELECT * EXCLUDE (column_to_exclude)
```

PostgreSQL/Redshift and MySQL have no `EXCEPT` for column selection. In those dialects, the reference says, you must list the columns that you want explicitly, leaving out the unwanted one.